**Q: Scoped Atlassian token, Claude Tag. First steps to set up the gateway bundle?**

Tokens with scopes connect through Atlassian's `api.atlassian.com` gateway, using a custom connector placed inside a new bundle. Create the bundle first:

1. Go to **Organization settings > Claude Tag > Bundles** (`https://claude.ai/admin-settings/claude-tag?access=presets`).
2. Click **Add**, enter a name such as `Atlassian gateway`, and click **Create**. The bundle's page opens.
3. Under **What's in it**, click **Add**.
4. Select **Connector**, then select **Custom connector**.

You then fill in the custom connector form with the gateway's details. The new bundle applies nowhere until you add a workspace or channel to it under **Where it applies**.